`approved_by`, `approved_at` and `approval_state` are the approval fields of the supplier-caused flag, a handoff contract in the claude-for-manufacturing plugin that `root-cause-capa` emits and `supplier-quote-request` consumes. They implement the contract's rule 8. `approved_by` is a string or null naming the human owner who confirmed the determination, and `approved_at` is a timestamp with zone or null; both are required to act. `approval_state` is a required enum with the values `draft`, `approved` and `rejected`.

```yaml
approved_by: "Priya Raman, Quality Manager"
approved_at: 2026-09-08T11:40:00-04:00
approval_state: approved
```